# Quick reference: size and retry limits in Claude Code 2.1.333

Version 2.1.333 of Claude Code came out on November 30, 2026. Four of its entries concern what happens when something is too large or too slow.

| Area | Limit or trigger | What the release did |
|---|---|---|
| Artifact tool asset uploads | 32 MiB per file | Raised the limit from 20 MiB |
| VS Code extension `open` links | 5,000 characters | Refused longer prompts |
| Bash edit diff in very large git repositories | 8 failed tries with no quick success | Stopped trying there for the session |
| Images sent to the API | Refused for size and listed by the API | Removed only those images |

**How large can an Artifact tool asset be?** A file of up to 32 MiB is accepted. A 25 MiB file was over the old 20 MiB limit and fits the new one.

**Which links have the character cap?** The cap applies to `vscode://anthropic.claude-code/open` links in the VS Code extension. A prompt over 5,000 characters is refused.

**What does the count of 8 govern?** The release improved how long Bash commands wait for the Bash edit diff in very large git repositories. Once 8 tries have failed with no quick success, Claude Code gives up on it in that repository for the session.

**Do refused images come back?** They do not. When the API lists the images that it refused for size, those alone are removed and they stay out on later turns.